Investors may ask a firm for capital-account reports, look-through data or exposure cuts. In those cases the data comes from systems of record and the format is the requesting investor's template, with Claude doing the preparation. That is the approach Anthropic describes in its guide "The AI investment firm," in the use case titled "Preparing for meetings and handling investor requests."